**MCP server runs on a different host than the tunnel proxy. Encrypted between them by default?**

Claude Enterprise. Our route points at an `http://` address.

**Answer:** No. The tunnel's encryption terminates at the proxy. It decrypts every request and forwards it along a route, which leads to the MCP server's internal host and port. With an `http://` route, that final hop travels unencrypted.

If your network needs encryption beyond the proxy, change the route to `https://`. Switching the scheme isn't the whole job: `https://` routes also need a certificate authority (CA) setting in the proxy settings, so configure that at the same time.